To keep stored chats small, an engineer at a bicycle-repair booking service shortens any very long string before saving a conversation and sending it back on the next turn. One field full of unreadable characters looks like an obvious thing to trim, and she has also wondered about decoding it.

She should do neither. The field belongs to the advisor tool in the beta Claude Messages API (`POST /v1/messages`). When an `advisor_tool_result` content block contains an `advisor_redacted_result`, its `encrypted_content` string is an opaque blob containing the advisor's output. It must be round-tripped verbatim, which means sent back exactly as it arrived, and it must not be inspected or modified. Her shortening step needs an exemption for it. In Python, on a parsed content block:

```python
def keep_verbatim(block):
    return (
        block["type"] == "advisor_tool_result"
        and block["content"]["type"] == "advisor_redacted_result"
    )
```